**We run in both AWS and Google Cloud and want one auth setup for our self-hosted Claude Managed Agents workers. Could a single environment key from the Console cover both?**

No, it covers neither. Self-hosted sandboxes (`config.type: "self_hosted"`, where tools execute on your infrastructure) are supported on Claude Platform on AWS and on Claude Models on Google Cloud (Anthropic managed), but both refuse Console-generated environment keys. The worker, meaning the process that polls the work queue and runs tool calls, signs in with credentials native to each platform:

- **Claude Platform on AWS:** AWS IAM (SigV4), or an API key generated in the AWS Console.
- **Claude Models on Google Cloud (Anthropic managed):** Google Cloud credentials.

Plan for two authentication paths, one per cloud.